**Self-test: true or false on MCP tunnel leaks**

Each statement concerns a research preview MCP tunnel in Claude Enterprise whose page in claude.ai says "Use connect tokens for this tunnel" or shows a **Beta token**. An Owner is a user with the Owner or Primary Owner role.

**1. "Once the exposed Beta token is dealt with, the response is over."**
False when more was exposed. The response covers each case that applies: the Beta token; a Tunnels API key, cluster, host or Owner's account; and anything else. An Owner's account exposed alongside a Beta token triggers two of them.

**2. "If an Owner's account could be exposed, the team goes to the compromise procedure after revoking the API keys."**
True. An Owner revokes each active Tunnels API key, and the team then responds as for a compromised MCP tunnel. The same holds for an exposed cluster or host. Checking each tunnel is part of that procedure.

**3. "On a release before 3.0.0, a suspicious certificate should be revoked right away."**
False. For a tunnel on such a release, the check is requested from the Anthropic account team, and no certificate is revoked until then.

**4. "Someone who copied a connect token can read our MCP traffic."**
False if the token is all that they have. A connect token is what a cluster or host uses to connect to the tunnel, and it isn't enough to read the requests.

**5. "So a revoked connect token can do no more harm."**
False for a while. Until its open connections end, the holder can take requests meant for your MCP servers, and those requests can fail.